Before approving a pull request, a tech lead at a logistics company pauses. The change lets their Model Context Protocol (MCP) server ask dispatchers to tick several depots instead of picking one, and she wants to know whether the protocol's designers flagged any risk in these new choice formats.

The design comes from SEP-1330, "Elicitation Enum Schema Improvements and Standards Compliance", an MCP proposal created on 2025-08-11 that has reached Final status. It added multi-select and titled enum schemas for elicitation, where a user is asked to make a selection. Its security review identified no security implications, and the reason given was that the change is purely about schema structure and standards compliance.

That finding describes the proposal as accepted. Protocol changes made after finalization are not reflected in SEP-1330, so she takes authoritative requirements from the current MCP specification and its changelog.